**Q: Silly question, but those little words Claude Code shows next to the spinner while it's working: can I change them? My team would love some inside jokes there.**

Those are called spinner verbs, and you can customize them. Ask Claude in a Claude Code session to do it for you, and say whether your verbs should add to the default list or replace it. A request might read:

```
Customize my spinner verbs: add "Brewing" and "Untangling" to the default list
```

To share the verbs with your team, check the `settings.json` into source control.